**Adding a version to an existing plugin returned `registration_pending`. Should I hold off until its scan finishes?**

There is no need to wait for the scan. After Create a version in the Plugins API returns this `503`, the version is stored, and its ID is in `details.plugin_version_id`. What did not finish is the registration of its skills with claude.ai, and sending the same request again reruns it.

The one thing to wait for is `retry-after`: if the response has that header, wait that long first. A scan that is still `processing` does not block the resend, and neither does `x-should-retry: false` on this first response. Expect one more identical version, normally served at once, which can cost members the plugin through content scanning.